After a prompt reaches a language model like Claude, some time passes before the model generates the opening unit of its output, the first token. The shorter that interval, the faster the response gets started. The performance metric that captures this interval is time to first token, usually shortened to TTFT, and smaller values indicate a quicker start.